**Resend or reword?**

A user message given to a call on a Claude message thread (beta) can be missing from the conversation afterward, and the right follow-up depends on the cause. If the call broke before a response began, such as on an API error, pass the same messages in again. If the response came back with `stop_reason: "refusal"`, send a reworded message instead. Both outcomes come from the SDK thread helper, which discards a call's messages in these two cases.